Coteach is a plugin listed in the Claude marketplace and built for K-12 math educators, meaning teachers of mathematics from kindergarten through twelfth grade. Its job is to help those educators create classroom-ready math diagrams directly in Claude. The marketplace listing sums up the plugin with the line "Create classroom-ready K-12 math diagrams in Claude" and offers an "Add to Claude" button for installing it.